Before an important call with an outside company, it helps to know which topics you have covered lately and which ones the other side may raise. A summary of the latest email threads with those contacts provides both. You can request one from Claude in Chrome, the browser extension that reads your email directly in Chrome while you are logged into Gmail.